**How can I find out how many tokens my prompt is for Claude? Is there an API for that?**

Yes. The Claude API has a dedicated endpoint called `count_tokens`, reached at `POST /v1/messages/count_tokens`. It gives accurate token counts against Claude models. You send it a model ID and the messages you want measured, and the count comes back in the `input_tokens` field of the response.

SDK methods exist for it too. In the Anthropic Python SDK the call is `client.messages.count_tokens(...)`, and in the TypeScript SDK it is `client.messages.countTokens(...)`. From a shell, the `ant` CLI offers `ant messages count-tokens`. Whichever route you take, pass the model ID that you plan to use for inference, because counts are model-specific.